A maintainer of a charting library has started asking teammates to hold their commits locally until the work is finished. She fears that every work-in-progress push, and every update from outside contributors working in forks, starts another paid review.

The workaround isn't needed. Automatic reviews in Claude Code Review skip both draft pull requests and pull requests from forks, so pushes to them don't add reviews. Her teammates can open a draft and push as often as they like without raising the automatic review count. If the repository's **Review runs** setting, which controls how many reviews a pull request gets, is **Once after PR creation**, a review runs when the draft is marked ready for review. When she estimates monthly spend, pushes to drafts and fork pull requests add no automatic reviews.